Invalid JSON combined with a `sandbox` key is the pairing that halts Claude Code at start-up. Writing the key so that it switches the sandbox off doesn't avoid the halt. The check was introduced in release 2.1.323, and it concerns the file that is passed to Claude Code with the `--settings` option.